Pricing an acquisition calls for benchmarks, a view of how much debt the target can carry, and lessons from earlier deals. Claude, working through its Databricks connectors, might get each from a different tool. Benchmarks come from comparables for similar-sized companies in the same sector, queried in plain English through Genie. Leverage scenarios and covenant compliance stress tests come from an organization-defined Unity Catalog function, named `estimate_debt_capacity()` at one example private equity firm. Precedent transactions and value creation playbooks are found by meaning in the firm's `due_diligence_index`, using AI Search.